One entry in a campground-reservation agent's freshly reorganized notes gives the wrong number of tent sites. Everything else looks right, and the developer is about to rerun the whole job with "fix the tent-site count" added to the request.

Rerunning is the wrong tool. The job was a dream, a research-preview feature of Claude Managed Agents that synthesizes a new memory store from an existing store and past session transcripts. Its `instructions` field offers high-level steering, and directives aimed at particular lines generally make no difference.

For a targeted correction, the developer edits the output store directly with the Memory Stores API. After the dream's `status` is `completed`, the `memory_store` entry in `outputs` references that store, which is an ordinary memory store in the workspace. The single memory can be changed there before the store is attached to future sessions.